Teams that want fewer nit comments, no findings on generated files, or a lower severity for some finding can ask for each of these in writing. Claude Code's Code Review follows severity reductions, nit caps, and exclusions of paths, files or whole classes of issue when they appear in the root `REVIEW.md` and the review reads that file from a protected default branch. The instructions must already be merged, since a pull request's own changes to the file aren't read.